**Do uploaded files travel with a shared Claude chat?**

*I uploaded a document to Claude, we discussed it at length, and now I'd like to share the chat by link. Will the people who open it get my document too?*

No. An attached file is left out of the snapshot that Claude creates when you share a chat, and the file remains private. What anyone with the link does see is the conversation: your messages and Claude's responses. So if Claude quoted or summarized parts of your document in its replies, that text is part of the visible conversation even though the file is not. It also means a reader who needs the original document won't find it in the shared chat.